**Two sessions that don't appear in the list**

Malik, a release engineer, runs `/resume` in a Claude Desktop SSH remote session to browse the Claude Code sessions saved on his build host. Two that he expected are absent: one that he ran from the app last week and archived, and one that his nightly script started with `claude -p`.

Each absence has a known cause. A session can be missing when Claude Desktop already has it for this host, whether in the sidebar or archived, so Malik looks for last week's session among his archived ones in the app. A session can also be missing when a program started it, and `claude -p` is an example, which accounts for the nightly run. If neither cause fits, he checks whether the session was saved for another folder, even a subfolder.